**Attaching an encryption key and a user profile to a Claude Workspace in one update. Which 400 codes mention those?**

Watch for these values of `error.details.error_code` from the Claude API's beta Update Workspace endpoint, POST `/v1/organizations/workspaces/{workspace_id}`. All of them use HTTP 400:

- `external_key_validation_failed`
- `external_key_validation_timed_out`
- `key_profile_mismatch`
- `user_profile_cleared`
- `user_profile_not_found`

The related body parameters are `external_key_id`, the ID of a customer-managed encryption key (CMEK) configuration, and `user_profile_id`, the ID of a user profile. Setting `external_key_id` requires CMEK to be enabled for your organization. A user profile can't be set on a Workspace whose External Key isn't bound to that profile, and neither value can be replaced or removed once set. The code `external_key_changed` also names a key, but it comes with HTTP 409.